**I upgraded the TypeScript Agent SDK and switched models, and now Claude never calls `TodoWrite` or `TaskCreate`. I thought every model got those automatically?**

Whether you get them depends on the model. In Claude Code v2.1.268 and later, which the TypeScript Agent SDK bundles from v0.3.268, the five task-tracking tools (`TodoWrite`, `TaskCreate`, `TaskGet`, `TaskUpdate` and `TaskList`) are on by default only for Claude Opus 4.7, Claude Sonnet 4.6, Claude Haiku 4.5 and earlier models. Any other model goes without them unless you opt in, and that includes model IDs that Claude Code doesn't recognize. Check which model you moved to. If it falls outside that group, the missing calls are expected until you opt in to the tools.